Top-level `input_tokens`, `output_tokens` and `cache_read_input_tokens`, like every other top-level `usage` field, are sums over all executor iterations when a Messages API request uses the beta advisor tool. The executor is the model doing the task and consulting an advisor model along the way. Two executor iterations with 412 and 1348 input tokens give a top-level `input_tokens` of 1760. Each executor iteration re-sends the growing conversation, including earlier output, so that sum is larger than any single prompt.